A contractor for a sales training firm has written a class that produces demo footage, and it compiles. He has not yet told the meeting software to use it as the participant's picture.

Registration is the missing step. In the Zoom Meeting SDK for Windows, the code obtains an `IZoomSDKVideoSourceHelper` from `GetRawdataVideoSourceHelper()`, passes it the video source with `setExternalVideoSource`, and then joins. The send-raw-data example in the Zoom plugin for Claude (anthropics/knowledge-work-plugins) uses this order, where `ZoomSDKVideoSource` is its class implementing `IZoomSDKVideoSource`:

```cpp
ZoomSDKVideoSource* videoSource = new ZoomSDKVideoSource("my_video.mp4");

IZoomSDKVideoSourceHelper* videoSourceHelper = GetRawdataVideoSourceHelper();

videoSourceHelper->setExternalVideoSource(videoSource);

meetingService->Join(joinParam);
```

The source is set before `Join` is called, and the custom video then becomes the "camera" in the meeting.